The example CLAUDE.md in Claude Academy's AI-native SDLC playbook was written for the repo of an insurer's customer portal. CLAUDE.md is the context file Claude Code reads at the start of every session. The example is markdown, with a title and four headed sections of short bullets. Its headings are:

```markdown
# Claims portal
## Commands
## Conventions
## Architecture
## Things Claude gets wrong
```